Financial analysis and investment research in Claude can draw on real-time market data, fundamental analysis, earnings estimates and research insights through a connection that Anthropic announced in "Cowork and plugins for finance." The connection is an MCP connector, which gives Claude direct access to an institutional data platform, and the one that supplies this material is the FactSet connector.